**Q: My understanding is that once Claude Code is inside a dev container, skipping permission prompts costs nothing, since it's all isolated anyway. So no extra setup needed?**

It does cost something. With `--dangerously-skip-permissions`, you lose the chance to look at each tool call before Claude Code runs it. The container confines command execution, but a bypassed session can still reach anything the container's network policy allows, and it can modify files in the bind-mounted workspace on your host.

Pair the flag with network egress restrictions, meaning limits on the container's outbound traffic. You can restrict it to only the domains Claude Code needs. The reference dev container in the `anthropics/claude-code` repository does its filtering with a script called `init-firewall.sh`, or you can rely on your own network controls.